A platform engineer at a logistics company runs Claude Code on Amazon Bedrock and wants its small background tasks served from a different AWS region than the main session. She set a region override, but the background work stayed in the session region.

The variable for this is `ANTHROPIC_SMALL_FAST_MODEL_AWS_REGION`, which overrides the AWS region for the Haiku-class model on Amazon Bedrock or Amazon Bedrock Mantle. On Amazon Bedrock it has a precondition: it takes effect only when `ANTHROPIC_DEFAULT_HAIKU_MODEL` or the deprecated `ANTHROPIC_SMALL_FAST_MODEL` is also set. Without one of those, Bedrock runs background tasks on the default Sonnet model or the primary model in the session region.

She needs both variables in place before launching `claude`:

```bash
export ANTHROPIC_DEFAULT_HAIKU_MODEL="<haiku-model-id>"
export ANTHROPIC_SMALL_FAST_MODEL_AWS_REGION="<aws-region>"
claude
```

`ANTHROPIC_DEFAULT_HAIKU_MODEL` is the model ID that the `haiku` alias resolves to, and it is also used for background functionality.